**How to run the tests in anthropic-sdk-typescript**

The anthropic-sdk-typescript repository, home of the Anthropic TypeScript SDK, is one pnpm workspace defined in `pnpm-workspace.yaml`. Only the root `package.json` pins `packageManager`.

**1. Run the full suite.** The test script runs vitest at the root first and then in each platform package.

```sh
./scripts/test
```

**2. Narrow the root run.** Extra arguments reach the root run only. The command below limits that run to one file, and the suites of the platform packages still follow it.

```sh
./scripts/test tests/lib/parser.test.ts
```

**3. Decide whether live tests should run.** Tests talk to the mock server, a mocked `fetch` or recorded fixtures. Those that call a real endpoint, such as `packages/google-cloud-sdk/tests/live.test.ts`, are skipped unless `ANTHROPIC_LIVE=1` is set.

**4. Check real runtimes and bundlers.**

```sh
pnpm test:ecosystem
```

This command runs `ecosystem-tests/cli.mts` against targets that include Deno, Bun, Cloudflare Workers, edge, browsers and TypeScript 5.0. The repository's CLAUDE.md permits marking a project `knownFailure` only when its fix is already tracked.

**5. Add parity tests for Node-only code.** A new Node-only subpath needs both runtime and type-level parity tests, and `tests/tools/node-browser-stub.test.ts` is the example CLAUDE.md gives. The subpath also has to be listed in two places: the `browser` field and the hardcoded list in `scripts/utils/postprocess-files.cjs`. In a hand-written browser shim, every value export throws `<exportName> requires Node.js or a Node-compatible runtime`.